**A key for this terminal session only**

Say you have just created a Claude API key and want to try a few requests right away in the terminal that is open. You can hand the key to both the Claude SDK and Anthropic's `ant` CLI at once through an environment variable that each reads automatically. The value applies to that shell session, and a new shell will not have it from this command. The variable is `ANTHROPIC_API_KEY`:

```bash
export ANTHROPIC_API_KEY="sk-ant-..."
```